**Choosing between an API key and Azure identity for Microsoft Foundry**

A Microsoft Foundry API key covers the whole project and is not rotated automatically, although a Claude apps gateway accepts one through `auth.api_key` on its `foundry` upstream. The preferred route has the gateway obtain credentials via `DefaultAzureCredential`, drawing on environment credentials, the Azure CLI, or Managed Identity when running on AKS, ACI or App Service. In `gateway.yaml`, that route is switched on with `use_azure_ad`:

```yaml
    auth: { use_azure_ad: true }
```